A tool that works the queue of Claude Enterprise members' requests for higher spend limits will never find two open requests from the same person, because a member can have only one awaiting a decision at any moment. Once a decision is recorded it is final for that request, whether the outcome was approval or refusal. The Claude Enterprise Admin API (public beta; Enterprise plans with usage credits enabled) labels the single open request `pending` and treats `approved` and `denied` as the two terminal statuses.